Plugin order and plugin conflicts in an RPG Maker project can be checked by Claude, which can also give a summary of what every one of those RPG Maker plugins does. This ability comes from RPG Maker Helper by oasis-b, itself a Claude plugin for MV and MZ games, through its command `/plugin-audit`.